**Briefing: the Loops plugin in the Claude marketplace**

Loops has an entry in the Claude marketplace at claude.com/marketplace/plugins/loops, where it appears under the tagline "Run Loops with Claude". The listing presents the plugin as a way to work with Loops without leaving Claude, and its instruction to users is a single sentence: "Just tell Claude what you want to do." The page carries an "Add to Claude" link, which opens in a new tab.

**Scope of work.** According to the listing, a user can do the following from within Claude:

- manage contacts and mailing lists
- send transactional emails
- work with events
- access everything else available through the Loops API

The last item sets the reach that the listing claims for the plugin. The first three are named examples, and the stated scope extends to whatever the Loops API, the application programming interface of Loops, makes available.

**Tools.** The plugin provides four tools, which the listing gives by name only:

1. `describe`
2. `execute`
3. `search`
4. `teams`

None of the four names refers to contacts, mailing lists, emails or events, so the tool list does not mirror the task list item for item. The listing frames use of the plugin in terms of tasks: the user states a goal to Claude and stays in Claude while working with Loops.